**Frozen baseline files and the neutral `win` value**

A frozen reference is the baseline's output saved to disk once, for example at `baseline/ref/<id>.html`, in a pairwise eval of a Claude app that will be used for hillclimbing (improving the app over repeated rounds). Each later variant's fresh output is judged against those files. They are never regenerated, since doing so silently changes what "win rate" means between rounds. The baseline's own rows carry the comparative metric at its neutral value, such as `win = 0.5`, because the report breaks if the primary metric is missing on the reference variant.